Before approving a pricier configuration, the manager of a car-rental FAQ bot asks its developer a fair question: how much of the speedup comes from the extra money? The developer's summary of the Claude API tests lists only response times.

The `/claude-api latency-optimize` workflow reports seconds, quality and cost together for every result. When a result depends on paying more, it also shows what the changes that add no cost deliver on their own, right beside it. For the FAQ bot, the summary becomes two lines with three figures each. One line gives the wait, the eval outcome and the dollars for the no-added-cost changes alone. The other gives the same three figures with the paid change included. The manager can then see what the additional spending buys. "Adds no cost" refers to dollars only, so that line needs its quality result too.